**100,000 tokens for the job, far fewer for each call**

A security-audit agent on Claude Opus 5.5 might be told it has 100,000 tokens for the whole job while each of its API calls may generate only 16,000. The reverse arrangement, with the single-call number larger, is equally allowed. The job-wide figure is guidance that spans every request in the loop, and the per-call figure is a hard limit on generated tokens, so neither has to be at or below the other. In the Claude Messages API these are `task_budget` (beta, header `task-budgets-2026-03-13`) and `max_tokens`.